**Q: I already set `betas` on my Anthropic Terraform provider. I figure that setting `betas` on the `anthropic_beta_workspaces` data source overrides those values, so I need to repeat them there. Is that how it works?**

It isn't. The data source's `betas` argument adds to the provider's list rather than replacing it. It is an optional list of strings, and its values are sent in the `anthropic-beta` header in addition to the provider's own `betas`. You only need to list the extra values that this Workspace lookup needs.

For example, this block sends `efs-2026-10-01`, the value that makes Terraform read the `inference_data_privacy` attribute, alongside whatever the provider already sends:

```hcl
data "anthropic_beta_workspaces" "all" {
  betas = ["efs-2026-10-01"]
}
```